**Q: Why would /review-contract object to an indemnity covering "any breach"?**

According to the /review-contract skill in Anthropic's legal plugin, indemnification for "any breach" is too broad because it essentially converts the liability cap into uncapped liability. The skill lists it among four common indemnification issues. The other three are a unilateral indemnity for IP infringement when both parties contribute IP, no right to control the defense of claims, and indemnification obligations that survive termination indefinitely. The skill assists with legal workflows but does not provide legal advice, and its analysis should be reviewed by qualified legal professionals before being relied upon.